**I'm new to running ads. I have a draft for a Meta campaign and a video ad I'd like to understand better. Can the Hermoso Ad Research plugin help with either one?**

It can help with both. Hermoso Ad Research, a read-only plugin in the Claude marketplace, can break down a video ad, and it can check ad copy against Meta's advertising standards. Keep in mind who produces the results: the video breakdown and the policy verdict on your copy are both written by an AI model that Hermoso AI runs. You will need a Hermoso account to use the plugin, and it is free to start.